Gateways differ in the kind of request they accept, so a self-hosted Claude Managed Agents server has to be told which kind to send. It supports three: `anthropic-messages`, `vertex-raw-predict`, and `bedrock-invoke`. Find out which one your model gateway takes, and write it in `inference.gateway.format` (environment variable `CMA_INFERENCE__GATEWAY__FORMAT`). You can't leave the choice out when the inference provider is `gateway`, because no format is selected by default.